Anthropic's aia-generation skill for AI impact assessments (ai-governance-legal plugin, claude-for-legal repository) scripts what Claude says when legal research coverage looks thin. Claude states how many results the tool returned and then offers four options: (1) broaden the search query, (2) try a different research tool, (3) search the web, with results tagged `[web search — verify]` and checked against the issuing authority before anyone relies on them, or (4) flag the point as unverified and stop. A lawyer decides whether lower-confidence sources are acceptable.